Kwame, a platform engineer at an agricultural technology company, copies a working Terraform setup that signs in with an Anthropic key and tries to adapt it for agents on Amazon Bedrock. He needs to know which lines and environment variables carry over.

Several don't. With `platform = "bedrock"`, the Anthropic Terraform provider doesn't offer the arguments `organization_id`, `profile`, `api_key`, `auth_token`, or `base_url`, so Kwame removes them from the block. The provider signs in with the AWS default credential chain or `aws_profile` instead.

Environment variables fall into two groups. The provider ignores `ANTHROPIC_API_KEY`, `ANTHROPIC_AUTH_TOKEN`, and `ANTHROPIC_BASE_URL` on Bedrock, so leaving them exported has no effect there. `ANTHROPIC_BEDROCK_BASE_URL` is different: the provider stops if it is set, and Kwame must clear it from his shell and pipeline before a run.